**Questions and answers: "elegant simplicity" at Base44**

*Where does the phrase come from?*
It appears in the description of a Code w/ Claude 2026 session titled "From one person to 80: Scaling a hypergrowth engineering org with Claude Code." That talk covers how Base44 grew its engineering organization using Claude Code, and it examines the patterns the company used in each phase of that growth.

*What does the principle mean?*
According to the session description, "elegant simplicity" is the principle that kept Base44's architecture "intentionally boring." The word "intentionally" matters: the plainness of the design is described as a deliberate choice.

*Why would a team want a boring architecture?*
The reason given is tied to Claude Code. The description says the architecture stayed boring so that Claude Code could keep up at every step as the company grew.

*What growth did Claude Code have to keep up with?*
By the description's account, Base44 went from a lone engineer to hyper-growth. Along the way it was bought by Wix and took in a wave of new engineers, and it then shipped more quickly than any reasonable hiring plan could carry.

*How much attention does the talk give the principle?*
The description names two things the talk goes deep on. One is the set of phase-by-phase patterns, and the other is the "elegant simplicity" principle itself.